**Describing a task hierarchy in an MCP status response**

To tell a client which subtasks to run, a status response would need a pre-generated ID, a tool name and optional arguments for each one, and a subtask would need a pointer to its parent. SEP-1686, a historical Model Context Protocol (MCP) proposal created 2025-10-20, sketched this as future work by adding two optional fields beside `taskId`, `status`, `keepAlive`, and the optional `pollFrequency` and `error`. In non-normative TypeScript:

```typescript
parentTaskId?: string;        // ID of parent task, if this is a subtask
childTasks?: Array<{          // Subtasks required by this task
  taskId: string;             // Pre-generated task ID for the subtask
  toolName: string;           // Tool to call for this subtask
  arguments?: object;         // Arguments for the tool call
}>;
```

Forward compatibility with `parentTaskId` and `childTasks` was a stated design aim of the existing metadata and lifecycle. The current specification overrides the proposal.